**Debugging our Zoom Team Chat integration has been a slog, so I was thinking of just writing everything to the logs, tokens included. The more detail the better, right?**

That goes against the security guidance of the team-chat skill in the partner-built Zoom plugin for Claude, part of the anthropics/knowledge-work-plugins GitHub repository. Two kinds of data should stay out of your logs: tokens, and PII, which stands for personally identifiable information. What the plugin does recommend logging, as an operational practice, is request IDs and correlation IDs, the identifiers that label a request and link related activity together. Record those IDs in your Team Chat integration and leave the tokens and personal details out.